The slash command `/claude-api` is the manual entry point to the `claude-api` skill, the open-source Agent Skill that holds reference material for Anthropic's Messages API and Claude Managed Agents (beta). It accepts three forms: the bare command, the command plus a subcommand, or the command plus ordinary prose. Any environment with the skill installed responds to it.

```text
/claude-api
/claude-api migrate
/claude-api help me add streaming to this chat UI
```